Planning a model switch under preserved thinking, the Claude API feature that governs reuse of earlier thinking blocks, includes two lookups. The first is whether the model you are moving to reads thinking blocks from the model you are leaving. Greater capability is no guarantee, and the reasoning can still be dropped. The second is the thinking setting in your request: if the new model doesn't accept that thinking type, the result is a 400 error.